# Worked example: retiring a group's Claude Code managed settings

Suppose that an organization is in `rbac_groups` mode and an administrator wants to drop the Claude Code managed settings of one RBAC Group. The administrator uses the beta Claude Code Managed Settings API.

Before deleting anything, the administrator checks the default settings. In `rbac_groups` mode, the default is what members receive when they belong to no RBAC Group in `rbac_group_order`, the organization's RBAC Group order.

```http
GET /v1/organizations/claude_code/managed_settings/rbac_group_default
```

If the default needs to change, a `POST` to the same path sets or replaces it. Given `null`, that `POST` clears the default instead.

```http
POST /v1/organizations/claude_code/managed_settings/rbac_group_default
```

Next comes the deletion itself:

```http
DELETE /v1/organizations/claude_code/managed_settings/rbac_groups/{rbac_group_id}
```

This request deletes the group's Claude Code managed settings and takes the group out of `rbac_group_order`, so the administrator needs no separate call to remove it from the order. A member of the retired group who belongs to no other group in the order now fits the description of those who receive the default settings.

The same two removal actions matter when the API returns `cmek_feature_unsupported`, an HTTP 400 error stating that a stored settings document currently cannot be read or replaced. An administrator who no longer needs those settings can delete the group's settings or clear the default. One who still needs them should contact support.